The Claude Messages API is stateless by default, so each request includes the full conversation history. Continuing a conversation means adding two entries to `messages`. The first is an `assistant` message that holds the response's `content` array unchanged, and the second is the next `user` message. During tool use, the `thinking` and `tool_use` blocks in that array must be returned exactly as they arrived.